**Rebuilding `cma-filesync` for each new release**

The `cma-filesync` build is a recurring job. In self-hosted Claude Managed Agents on Kubernetes, this image supplies the container that copies files in and out of sandboxes for the preview Files API. After copying is turned on, build the image again from the new archive at every upgrade, since sandbox pods can't start without it:

```bash
docker buildx build --platform "$PLATFORM" -f kubernetes/filesync/Dockerfile -t "$REGISTRY/cma-filesync:$TAG" --push .
```